# Design note: a sandbox per session for an internal build agent

**Context.** Our build agent runs on Claude Managed Agents through the Claude API. We use self-hosted sandboxes, a beta feature in which tool calls execute on our infrastructure while Anthropic runs the agent. A `self_hosted` environment behaves as a work queue, and an environment worker is the process of ours that claims sessions from it. We want each session to get a sandbox of its own.

**Launch options.** Three mechanisms can start one sandbox per session:

1. The Helm chart on Kubernetes
2. A spawn script
3. The SDK poller

**Decision.** Our services already run on Kubernetes, and the Helm chart is the route for running these sandboxes on Kubernetes, so we chose it. The spawn script and the SDK poller remain the alternatives if we leave the cluster.

**Internal tools.** The agent must query a build-status API that sits behind an MCP server in our network. A self-hosted worker can serve custom tools of our own, and those can include tools from an MCP server inside the network. We will wrap the server as custom tools served by the worker. This lets us skip an MCP tunnel, the mechanism through which Anthropic reaches MCP servers in a private network.

**Security.** Self-hosted sandbox environments operate under a shared responsibility model, so security is divided between Anthropic and us. The platform team will review that model before launch and record which duties fall to us.